**Q: There are so many interfaces in the Zoom Video SDK for Windows that I'm a bit lost. Which handful are the core ones?**

Five classes make up the Core SDK group in the Windows API reference of the partner-built Zoom plugin (anthropics/knowledge-work-plugins):

- `IZoomVideoSDK` is the main singleton object, covering session creation, callbacks and features.
- `IZoomVideoSDKSession` is the session information interface.
- `IZoomVideoSDKDelegate` carries the event callbacks for session events.
- `IZoomVideoSDKUser` is the user object interface.
- `IZoomVideoSDKUserHelper` is the user management helper.

Keep the last two apart: `IZoomVideoSDKUser` represents a user, while `IZoomVideoSDKUserHelper` handles user management. The singleton is the entry point, obtained from `CreateZoomVideoSDKObj()`, and you reach the session through its `getSessionInfo()` method.